A member who held an RBAC (role-based access control) group for only part of a UTC day still matches that group for that day, because attribution follows time of usage. The group can be given as a tagged `rbac_group_...` id, as seen in responses and the spend-limits API, or as a bare UUID, while a single member is given as a tagged `user_...` id from responses. Those are the `rbac_group_id` and `user_id` dimensions of `filter[]` (for example `filter[]=rbac_group_id:{id}`) on the Claude API's beta Get Connector Usage endpoint, `GET /v1/organizations/analytics/connectors`, for Claude Enterprise organizations with `read:analytics` keys.